**Skill-creator on deleting example files**

The skill-creator skill in Anthropic's financial-services repository says that any example files and directories not needed for a skill should be deleted. Its initialization script, `init_skill.py`, creates example files in `scripts/`, `references/`, and `assets/` when it generates a new skill directory. Those examples exist to demonstrate structure, and according to the skill-creator skill most skills won't need all of them.